**Does an already-allowed custom tool call still need a confirmation?**

*Claude Managed Agents, Python SDK. The `agent.custom_tool_use` event has `evaluated_permission == "allow"`. Should I send `user.tool_confirmation` before running it?*

No confirmation event is needed in that case. The `evaluated_permission` field holds the permission outcome for the call, and with `"allow"` your client runs the tool straight away, using `event.name` and `event.input`. It then sends one `user.custom_tool_result` whose `custom_tool_use_id` is `event.id`:

```python
if event.evaluated_permission == "allow":
    client.beta.sessions.events.send(
        session.id,
        events=[
            {
                "type": "user.custom_tool_result",
                "custom_tool_use_id": event.id,
                "content": [
                    {"type": "text", "text": call_tool(event.name, event.input)}
                ],
            },
        ],
    )
```

`call_tool(name, input)` is your own function, and its return value becomes the text of the result. The `user.tool_confirmation` event belongs to calls marked `"ask"`.